**`prefix_mismatch_behavior`: location, value, header, spellings**

`prefix_mismatch_behavior` tells the Claude API to drop mismatched thinking blocks when it is set to `"drop_block"`, for example in turns kept after a threshold compaction summary.

- It goes in the thinking block binding settings.
- The request must carry the `thinking-binding-controls-2026-08-01` beta header.
- Java and PHP spell it `prefixMismatchBehavior`.
- C# and Go spell it `PrefixMismatchBehavior`.

Claude Sonnet 5.5 and Claude Haiku 5.5 support the behavior only with `thinking: {"type": "adaptive"}`. Under other thinking settings on those models, the application removes the blocks itself.